**Q: If I set `allowedEgressHosts` in Claude Desktop on 3P, can anything override it in a Code session? I thought app configuration always wins.**

It wins over users and projects, but not over everything. Claude Desktop passes configuration keys to Code sessions in two ways. "Always applied" keys go directly to the Claude Code process as environment variables or launch options. Other keys, including `allowedEgressHosts`, `allowedPluginMcpServers`, and `userPluginMarketplacesEnabled`, are translated into Claude Code managed settings and supplied to the session as policy.

Keys applied as managed policy take precedence over user and project settings. If your organization has deployed a separate Claude Code policy, however, that policy can replace them.